**Keeping an experimental feature off**

Owen is the IT lead at an engineering firm that runs Claude Desktop on third-party (3P) against Amazon Bedrock. He prefers not to support experimental features, so he emailed developers asking them not to switch on the one in which Claude writes scripts that call its tools. An email enforces nothing.

That feature is Code Mode, an experimental Claude Code feature that users turn on in their own `settings.json` file. To keep it off, Owen adds `REPL` to `disabledBuiltinTools`, the Claude Desktop on 3P key that removes tools, in the place where his devices get their configuration.

One exception remains. A session that already runs in Code Mode on an SSH host can stay in Code Mode until the user archives or deletes it. Owen should ask developers who have such sessions to archive or delete them.